Homeowners upload utility bills and insulation notes to an energy audit service, which uses Claude Opus 4.8 to recommend upgrades in order of payoff. People spend real money on those recommendations, so weak analysis would hurt the product. The founder still wants to avoid paying for more tokens than necessary and asks how far down the setting can go.

The relevant control is the effort parameter, which trades Claude's capability for speed and cost. An audit like this is intelligence-sensitive: its value depends on the quality of the reasoning. For most such use cases, Claude Opus 4.8 should run at a minimum of `high`, the level that balances token usage and intelligence. The levels beneath it serve other needs. `medium` reduces tokens at the expense of intelligence, and `low` is reserved for work that is not intelligence-sensitive. The service sets `high` as its floor.